A developer on the overnight rotation wonders what a status bot should report at three in the morning if the dashboard it reads from is unreachable. She worries that no numbers could be mistaken for no problems. The fictional `weather-week.md` example in Anthropic's anthropics/oncall-kit repository covers this case. Its weather routine, which rates a made-up web shop's checkout health as a mood, hits a failed metrics fetch on Wednesday:

```
Wed 03:20  full cycle · metrics fetch FAILED · data_gaps=["metrics"] ·
           mood held at partly_cloudy (a missing signal is not a green
           signal — rule 18) · skip
```

The routine does three things. It records the missing input as `data_gaps=["metrics"]`, it keeps the mood at its previous level of `partly_cloudy`, and it skips posting. The reason is rule 18, which holds that a missing signal is not a green signal.